**The Workflow tool's approval when a background session resumes a workflow**

The Workflow tool's approval became the route for resuming a carried workflow in Claude Code background sessions as of version 2.1.300, released October 14, 2026. A carried workflow is one that the background session has brought along to continue. The change replaced the earlier approach, in which the session ran the workflow from the handoff file.